**Java backend, PHP admin tool, and a C# service. What's the mismatch setting called in each, and what's its default?**

The setting is `prefix_mismatch_behavior`, spelled `prefixMismatchBehavior` in the Java and PHP SDKs and `PrefixMismatchBehavior` in C# and Go. It lives under `thinking.block_binding` and requires the beta header `thinking-binding-controls-2026-08-01`. It controls what the Claude API does when a thinking block fails the prefix check, which verifies that `system`, `tools`, and earlier messages are unchanged since the block was produced.

There's no single default outcome. Left unset, the result depends on the model you send the request to: Claude Opus 5.6 returns a 400 error, for example, while Claude Opus 5.5 may or may not. Choose `"error"` or `"drop_block"` to decide for yourself.